**Q: Could someone show me a worked example of dividing up Claude surfaces across groups in Claude Enterprise? The theory isn't clicking.**

Claude Academy's deployment course uses an example organization called Pluto. A surface is any place members use Claude. Pluto's objective is broad daily use, so every group gets Claude chat and Claude Cowork. Claude Code is granted to Engineering and Platform, since writing code is what those groups do each day. One group, Payments-eng, has its Claude Code grant delayed until Pluto's visibility reporting is in place. Whatever surfaces remain are phased in one group at a time, as each group's work comes to call for them.